Image transcoding and code execution are kinds of endpoint processing on Claude Platform, and their location is not chosen by the per-request `inference_geo` parameter, which only places model inference. The geography for that processing, and for data held at rest, comes from a workspace-level value in the Claude Console named workspace geo. It is confirmed when a workspace is created, stays unchangeable afterward, and currently offers only `"us"`. Claude Platform on AWS and Claude Models on Google Cloud (Anthropic managed) give no way to configure it.